**Link-mode `command` plugins: where the directory must stay**

A link-mode plugin in Claude Code comes from a `command` plugin source with `"mode": "link"`, so its cache entry holds links to the directory that the command printed instead of copies. Claude Code follows those links at every startup. The printed directory therefore has to remain where it is for the whole time the plugin stays installed. A second rule concerns where sessions begin: a session started in the printed directory, or in any directory below it, doesn't load the plugin. Link mode can't be installed on Windows.